The "What We Shipped" webinar from Anthropic's Claude Code team has three parts. First, the team walks through new Claude Code features and improvements, explaining why each was built and how to adopt it. Second come practical tips and tutorials drawn from the workflows that team members actually use day to day. The third part is a live Q&A, in which attendees bring questions and get answers directly from the people building the product.